# Design note: serving the model catalog from an internal mirror (Claude Desktop on 3P)

**Context.** Claude Desktop on 3P (third-party) fills in model picker names, descriptions and effort options from Anthropic's signed model catalog. The boolean `modelCatalogEnabled` ("Model catalog metadata") controls the fetch and is on unless set to `false`. By default the app fetches from `downloads.claude.ai`. This note covers a network where devices cannot reach that host.

**Option A: turn the fetch off.** With `modelCatalogEnabled` set to `false`, the app sends no catalog request and relies on its bundled copy alone. The cost is staleness: a newer model may show no effort options until the app is updated.

**Option B: host a mirror.** The string key `modelCatalogUrl` ("Model catalog URL") points the app at a server inside the network.

```json
{ "modelCatalogUrl": "https://mirror.example.com/catalog.json" }
```

The mirror carries two Anthropic files, both unchanged: `https://downloads.claude.ai/model-catalog/v1/catalog.json` and its signature file. The app finds the signature by adding `.raw-sig.json` to the path of the configured URL.

**Constraints on option B.**

* The URL uses `https://` and must answer directly, because the app follows no redirects.
* Customizing the file is not possible. An edited or re-signed copy is refused, and the app keeps its last good one.
* An invalid value switches the catalog fetch off, with no fallback to `downloads.claude.ai`.

**What neither option affects.** The catalog never alters which models people can use. It does name the default model on the Claude API, also on AWS or Google Cloud, when the model list `inferenceModels` is unset. Under option A the bundled copy does that job.

**Delivery.** Both keys date from version 2.110.0, and neither is available in the Admin Console.